**Q: My worry is that after compaction the agent remembers the facts but forgets where it was in a multi-step job. Does the summary track progress too?**

It can. A summary from Claude API compaction (`compact_20260112`, beta `compact-2026-01-12`) can hold task state alongside facts, and the default summarization prompt asks for state, next steps and learnings.

In the Claude Cookbook demo of March 20, 2026, the summary opened with a task overview listing three phases. Batch 1 was marked DONE and Batch 2 IN PROGRESS, with the note "FILES HAVE BEEN READ, NOTE NOT YET RECORDED".

One warning: the `instructions` parameter completely replaces the default prompt rather than adding to it. If you supply your own, you are responsible for the full framing, including asking for task state.